Priya maintains a desktop assistant that talks to a company tool server, and her client asks for the tool list every thirty seconds just in case something changed. Most of those calls return the same answer, and real changes still show up late.

The Model Context Protocol (MCP), in specification version 2026-07-28, gives her a better fit: the `subscriptions/listen` request. It opens a long-lived notification stream that runs from the server to the client. A one-off request gets its reply and is finished, but this stream stays open and keeps delivering notifications until the client cancels it.

Priya's client sends one `subscriptions/listen` request with `"notifications": {"toolsListChanged": true}` in its `params`. After that it waits for `notifications/tools/list_changed` to arrive on the stream, and she can delete the polling timer.